**Pre-merge checklist for C# code that calls the Claude API**

Run through these five checks on any change that uses the Anthropic C# SDK.

1. **Custom request headers are set in a supported place.** Headers meant for all of a client's requests go in `ClientOptions.ExtraHeaders`. Headers meant for a copy of the client go through `WithOptions`. An initializer such as `new AnthropicClient { ExtraHeaders = ... }` will fail the build.

2. **Nothing counts on `ANTHROPIC_WORKSPACE_ID` to send a header under API key authentication.** With an API key, the SDK adds no header for that variable. If requests need `anthropic-workspace-id`, look for it as an entry in `ExtraHeaders`.

3. **Raw responses get deserialized.** `WithRawResponse` yields the HTTP response instead of the typed result, so code that needs a `Message` has a second awaited step:

```csharp
using var response = await client.WithRawResponse.Messages.Create(new MessageCreateParams
{
    Model = "claude-opus-5-6",
    MaxTokens = 1024,
    Messages = [new UserMessageParam { Content = "Hello" }],
});
Message message = await response.Deserialize();
```

4. **Earlier replies are converted block by block.** When a previous response, called `first` here, is sent back as history, each block passes through its `Json` property. The file also needs `using System.Linq`.

```csharp
new AssistantMessageParam { Content = first.Content.Select(b => new ContentBlockParam(b.Json)).ToList() }
```

5. **Every `SystemMessageParam` has the right neighbors.** This type carries a system instruction inside `Messages`, in mid-conversation. Confirm that a user message stands immediately before it, and that it either ends the list or precedes an assistant turn.